**Q: I keep hearing that JetBrains has Claude behind some of its AI features. Is that right, and how do they access it?**

That's correct. According to Anthropic's customer case study, JetBrains uses Claude in Amazon Bedrock, the fully managed service from Amazon Web Services (AWS), for its AI-enhanced development tools. Those tools include Junie, the company's AI coding agent. JetBrains is a medium-sized software company based in Europe and a leader in integrated development environments (IDEs). The case study lists the Anthropic product as the Claude Platform and the partner as AWS, and it describes the aim as helping programmers code faster, more accurately, and with greater enjoyment.